A 400 Bad Request while listing Claude Enterprise sessions from users' machines can come from a time window whose end is not after its start. Identical start and end values are valid in one case, when both bounds are the inclusive kind. Timestamps also have to follow RFC 3339 and state a UTC offset, as in `2026-07-01T00:00:00Z`. These rules govern the lower bounds `created_at.gte` and `created_at.gt` and the upper bounds `created_at.lt` and `created_at.lte` on the Compliance API endpoint `GET /v1/compliance/apps/sessions/local`; the inclusive pair is `created_at.gte` with `created_at.lte`.